A new hire on a food-truck locator app is asked to check which customers have a lasting tie between the app and their Claude accounts. She starts writing a database query, then wonders whether Anthropic shows this somewhere.

It does, in the Claude Console. Those ties are sign-in connections, part of signing in with Claude, and viewing them takes the Admin role. Someone with that role goes to the OAuth apps page at `https://platform.claude.com/customers/oauth-apps` and opens the app.

Two tabs show connections. **Overview** lists active ones under **Linked customers**, and **User events** shows sign-ins from the last 28 days with a **Connection ID** where there is one. Without the Admin role, she needs a teammate who has it. Signing in with Claude is a Beta Service; its behavior can change, and it might not be suitable for production use.